The alert-editor extension is an opt-in feature of Anthropic's On-Call Kit (anthropics/oncall-kit) and the only permitted exception to its read-only bindings. If `ONCALL.md` records the extension, the `metrics`/alerting binding may carry an additive-only rule-creation credential. `STACK.md`, the file that maps capabilities to tool connections, notes whether the team opted in, on what date, and under which credential name. The template's placeholder is:

```
{{not opted in / opted in on {{date}}, credential: {{name}}}}
```